Project tags, the Claude feature for labeling projects, chats, and sessions with an organization's own codes, is on automatically for eligible Claude Enterprise organizations. Being on does not alter anything by itself. Nothing changes until an Owner goes to Organization settings > Organization > Tags and selects Create tag.